**Which Apify plugin tool matches the task? A guide by tool name**

The Apify plugin in the Claude marketplace lists its tools by name without individual descriptions. This guide matches common needs to tools on the basis of those names. An Actor is Apify's term for one of the web scraping, crawling, data extraction and automation tools in its marketplace.

**If the need is to find an Actor,** the matching tools are `search-actors` and `search-actors-widget`.

**If an Actor's details are wanted,** the names to look for are `fetch-actor-details` and `fetch-actor-details-widget`.

**If the question concerns an Actor run,** four tools apply. The name `get-actor-run` refers to a run, `get-actor-run-list` to a list of runs and `get-actor-run-log` to a run's log. The fourth, `abort-actor-run`, is named for aborting a run.

**If the subject is a dataset,** the plugin offers `get-dataset`, along with `get-dataset-items` for items, `get-dataset-schema` for the schema and `get-dataset-list` for a list.

**If the question is about Apify's documentation,** the two relevant tools are `search-apify-docs` and `fetch-apify-docs`. They repeat the search-and-fetch pairing of the Actor discovery tools, although neither documentation tool has a `-widget` counterpart in the list.

**If there is a problem to report,** the plugin includes `report-problem`, the only tool in the list whose name starts with "report."